Every Friday, an IT administrator at a publishing house emails team leads to ask who handed work to Claude that week and which tools they used. He types the replies into a spreadsheet, and half the leads never answer.

Claude Cowork usage data is already available through two channels: the admin dashboard in claude.ai and the Analytics API, which is available on the Enterprise plan only. Together they show how an organization is adopting and using Claude Cowork, from high-level active user trends down to which skills and connectors see the most use.

He opens the dashboard for a view that refreshes daily. Because the publisher is on Enterprise, he also uses the Analytics API for programmatic access to data aggregated per day. Where members have the unified Claude experience, both channels report their chat and Cowork usage under `Chat and Cowork unified` instead of Chat or Cowork.